Settings that Claude Sonnet 5.6 refuses can be sent by software that doesn't yet know the model exists. The risk applies to tools that shape requests differently depending on which model ID they see, when their installed release predates the ID for Claude Sonnet 5.6 (`claude-sonnet-5-6` on the Claude API). The remedy is to upgrade that framework or gateway to a release that recognizes the ID.